**We built our design system at claude.ai/design a while back, so Claude Slides should pick it up automatically, right?**

Not yet. A design system that lives in standalone Claude Design, at claude.ai/design, has to be migrated before Claude Slides can apply it to a deck. The good news for a team is that this is not a task each person repeats: one person can migrate every design system in your organization, and they do it from the Artifacts page. After the migration, the design system is set up in Claude and can supply the fonts and colors for your decks.